**What's the syntax to let `web_fetch` use URLs from one specific tool's output? Could I also pass an empty list to mean no tools?**

Use a filter of type `only` inside `url_sources` on the Managed Agents `web_fetch` override. Among the tools that filter covers, only the named ones contribute fetchable URLs:

```json
{
  "name": "web_fetch",
  "url_sources": {
    "client_tool_results": {
      "type": "only",
      "tools": [{"type": "tool_reference", "name": "lookup_docs"}]
    }
  }
}
```

Here `lookup_docs` stands for a custom tool in the agent's own `tools` array. The filter's list needs between 1 and 128 entries, each named differently. An empty list is rejected, so write `"none"` when no tool's results should count. This shape is for the Claude API's beta Create Agent endpoint (`POST /v1/agents`, header `anthropic-beta: managed-agents-2026-04-01`).